An ID is the only argument PHP code supplies to remove a session or an environment in Claude Managed Agents. For a session, the value is `$session->id`. For an environment it is `$environment->id`, with the caveat that an environment still referenced by sessions cannot be deleted. Each object type has its own `delete()` method in the beta namespace of the Claude PHP SDK, one on `$client->beta->environments` and one on `$client->beta->sessions`.

```php
$client->beta->environments->delete($environment->id); // needs zero referencing sessions
$client->beta->sessions->delete($session->id);
```